**eDiscovery on the Compliance API in three steps**

An eDiscovery workflow on the Claude Compliance API usually proceeds in this order:

1. List the users of one or more organizations with List organization users, which requires the `read:compliance_user_data` scope on the Compliance Access Key.
2. Filter that list against your own external records.
3. Feed the remaining `user_...` IDs into chat and project queries.